**How to prepare for month-end-prep with QuickBooks or Zoho Books**

Month-end-prep, a skill in Anthropic's Small Business plugin, can close a month without every connector in place. These steps cover what an owner should have ready.

**1. For unconnected QuickBooks, export two reports.** The skill asks for the Profit & Loss report and the Transaction Detail by Account report as separate files, since a single file does not hold both. It tells Claude to ask for both by name, because asking for "a QB export" produces just one and a second round trip.

**2. For Zoho Books, export files even when it is connected.** Its connector lacks a report endpoint and a bank-transaction feed, so the skill requests the Profit and Loss export and a bank statement. The register and the uncategorised count come through the connector. Without the connection, add the Account Transactions export.

**3. Check the payroll connector.** Step 5a cross-checks the month's payroll totals against the ledger and needs Gusto or QuickBooks Payroll. With neither connected the step is skipped, the summary reads "no payroll connector", and payroll expense lines appear in the P&L unchecked.

**4. Be ready to answer for receipts.** When the Desktop connector is missing, the skill has Claude ask you to confirm receipt status for every flagged expense.

**5. Review the workbook.** The close packet's xlsx file contains these sheets:

- `P&L`: formatted P&L data from the ledger
- `Reconciliation`: matched and flagged transactions next to each other
- `Action Items`: flags still outstanding, such as uncategorized items and missing receipts
- `Payroll`: Step 5a totals beside the ledger's payroll expense, with the delta

Expect three sheets if no payroll connector is connected, because `Payroll` is included only when one is.